**Finding what an organization actually paid for Claude usage**

For the amount actually spent, with discounts, credits and negotiated rates already applied, read net spend, the column `total_net_spend_usd`. For the cost before any discounts or credits are taken off, read gross spend, the column `total_gross_spend_usd`. Both amounts are in US dollars, and both appear in the spend report CSV that organizations on Claude Team and Enterprise plans export from the Analytics dashboard.